`traces` is an optional body parameter of the Claude API's Update a Telemetry Destination endpoint, and it holds the traces settings to change on an organization's OpenTelemetry export target. Settings omitted from the `traces` object keep their stored values. Sending the whole parameter as `null` has a different effect: every traces setting is set to its create default. This body touches only one setting:

```json
{"traces": {"content_mode": "metadata_only"}}
```